The report spec of the Claude Security plugin for Claude Code, `report-spec.md`, governs how CLAUDE-SECURITY-RESULTS.md is written, and it defines severity as exploitability and impact rather than confidence. It sets four levels. CRITICAL is severe impact with nothing in the attacker's way. HIGH is severe impact behind one real hurdle. MEDIUM covers bounded impact, or serious impact behind several conditions. LOW means limited impact and demanding exploitation.